**Q: Which plans and models do I need for auto mode in Claude Code? We're on Bedrock, if that matters.**

Auto mode, in which a classifier model reviews Claude's actions instead of prompting you, is available on all plans and all providers. The model must be Claude Opus 4.6 or later, Sonnet 4.6 or later, Haiku 5.5, or a Fable model.

Bedrock does matter for some models. On Amazon Bedrock, Google Cloud's Agent Platform, Microsoft Foundry, and Claude apps gateway sessions, three models each need a minimum Claude Code version: v2.1.328 or later for Opus 4.6 and Sonnet 4.6, and v2.1.293 or later for Haiku 5.5. On Team and Enterprise, an administrator can also turn auto mode off for the organization.